**NPM or CDN: two ways to load Zoom Meeting SDK Web Component View**

Component View is the embeddable, Promise-based form of the Zoom Meeting SDK for the web. The Component View skill in the Zoom plugin of Anthropic's `knowledge-work-plugins` repository documents two installation routes.

**The NPM route** takes one command and one import:

```bash
npm install @zoom/meetingsdk --save
```

```javascript
import ZoomMtgEmbedded from '@zoom/meetingsdk/embedded';
```

**The CDN route** takes six script tags. Five vendor libraries come first, and the embedded meeting script comes last:

```html
<script src="https://source.zoom.us/{VERSION}/lib/vendor/react.min.js"></script>
<script src="https://source.zoom.us/{VERSION}/lib/vendor/react-dom.min.js"></script>
<script src="https://source.zoom.us/{VERSION}/lib/vendor/redux.min.js"></script>
<script src="https://source.zoom.us/{VERSION}/lib/vendor/redux-thunk.min.js"></script>
<script src="https://source.zoom.us/{VERSION}/lib/vendor/lodash.min.js"></script>
<script src="https://source.zoom.us/zoom-meeting-embedded-{VERSION}.min.js"></script>
```

| | NPM | CDN |
|---|---|---|
| Origin | Package `@zoom/meetingsdk` | `https://source.zoom.us` |
| Entry point | Import from `@zoom/meetingsdk/embedded` | `zoom-meeting-embedded-{VERSION}.min.js` |
| Vendor files listed in the page | None shown | React, React DOM, Redux, Redux Thunk, Lodash |
| Version | Not named in the command | `{VERSION}` placeholder in every URL |

The placeholder sits in different positions in the CDN URLs. For vendor scripts it is a directory (`/{VERSION}/lib/vendor/`), and for the meeting script it is part of the file name.

After loading, Component View is used through a client instance made by `ZoomMtgEmbedded.createClient()`. Calls on that client use async/await, and event listeners are attached with `on()` and removed with `off()`. The meeting is drawn inside one chosen container element. According to the skill, Component View is best for custom layouts and for apps written in React, Vue or Angular.